Sixteen is the maximum number of spend-reporting labels that one Claude Enterprise project can carry, and each label takes a single code for that project. These labels are project tags. A code like `CC-1042` is called the value, while the category it belongs to, like `cost_code` or `client_matter`, is called the tag. A project therefore can't hold two different `cost_code` values at once. Neither piece is private: names and values are visible to all users in the organization, which makes them the wrong place for sensitive details.